# Worked example: moving a Managed Agent onto a dream's output store

In Claude Managed Agents, a dream is an asynchronous job that consolidates a memory store and past session transcripts into a new store. The Code with Claude 2026 workshop "Agents that remember" creates one with the preview `ant` CLI, using `--model claude-opus-4-7`, and keeps its ID in `$DREAM`. The workshop requires opt-in to the research preview.

**Find the new store.** The dream's `outputs` array contains the memory store that it wrote. Filter for that entry, then list what was written:

```bash
MEM_OUT=$(ant beta:dreams retrieve --dream-id "$DREAM" --format json \
 | jq -r '.outputs[] | select(.type=="memory_store") | .memory_store_id')
echo "MEM_OUT=$MEM_OUT"

ant beta:memory-stores:memories list --memory-store-id "$MEM_OUT"
```

**Start a fresh session on it.** A memory store attaches when a session is created, and a running session has no in-place swap. Replacing the old store `$MEM` therefore means creating the next session with `$MEM_OUT`. `$AGENT` and `$ENV` are the agent and environment IDs from the workshop's bootstrap script.

```bash
SES_E=$(ant beta:sessions create --agent "$AGENT" --environment-id "$ENV" \
  --title "Post-dreaming recall" \
  --resource "{\"type\":\"memory_store\",\"memory_store_id\":\"$MEM_OUT\"}" \
  --format json | jq -r .id)

ant beta:sessions:events send --session-id "$SES_E" \
  --event '{"type":"user.message","content":[{"type":"text","text":"Give me a recap: which sessions have I attended, what resources do I have links for, and what follow-ups did I flag?"}]}'

ant beta:sessions:events stream --session-id "$SES_E" --max-items -1 --format pretty
```

The second command sends a `user.message` event and the third tails the replies.

**The expected result.** According to the workshop's talking point, the agent now recalls facts from sessions in which it never participated. Dreaming consolidated the historical transcripts into the store that the agent is reading. The workshop's shorthand for the change is "Goldfish → colleague."